A network administrator, Ngozi, is asked whether developers may test outside MCP servers from behind the company proxy. Her question is what happens when a hostile server names an innocent-looking OAuth URL that then redirects elsewhere, or whose DNS answer changes after it has been checked.

MCP Inspector v2 routes OAuth traffic through a destination guard that refuses link-local and cloud metadata addresses, and the guard handles both tricks. Each redirect hop is checked again. A hop that lands on another origin keeps only content-negotiation headers. The address that was checked is the address the Inspector connects to, so a DNS-rebinding name cannot swap targets between the check and the connection.

Ngozi's proxy changes the picture. When the Inspector runs behind `HTTPS_PROXY`, the proxy resolves hostnames. Keeping cloud metadata addresses out of reach then becomes the proxy's job, so she needs to block them there.